**Q: Turned on `requireCoworkFullVmSandbox`. Now Cowork ignores our MDM policy. Bug?**

It's expected. When your Claude Desktop managed configuration sets `requireCoworkFullVmSandbox`, Cowork runs Claude Code inside a virtual machine, and neither the device's MDM policy nor its managed settings file is present in that VM. Claude Code has no device policy to read there.

Remote Cowork sessions are in the same position: they run on Anthropic-managed VMs, where no device policy is available. Server-managed settings don't fill the gap, since Claude Code never fetches them from the claude.ai admin console in a Cowork session. Claude Code reads the device's policy by default only when the Cowork session runs on the user's machine outside the full VM sandbox.